A restaurant ordering assistant must check stock and then place an order. Its code always makes exactly two API calls, so it stops halfway whenever Claude asks for another function after seeing the stock levels.

The fix on the Claude API is an agentic loop, which repeats for as long as `stop_reason` equals `"tool_use"`. Each pass runs the requested tools, appends the assistant response and the results to `messages`, and calls the API again. This Python SDK version assumes the developer's own `tools` list, `run_tool` function and `messages`:

```python
import json
import anthropic

client = anthropic.Anthropic()

def call():
    return client.messages.create(
        model="claude-opus-5-6",
        max_tokens=1024,
        tools=tools,
        messages=messages,
    )

response = call()
while response.stop_reason == "tool_use":
    tool_results = [
        {
            "type": "tool_result",
            "tool_use_id": block.id,
            "content": json.dumps(run_tool(block.name, block.input)),
        }
        for block in response.content
        if block.type == "tool_use"
    ]
    messages.append({"role": "assistant", "content": response.content})
    messages.append({"role": "user", "content": tool_results})
    response = call()
```

Any other `stop_reason` ends the loop.